**My agent's `allowed_domains` includes a site, yet search never returns it. I thought the agent's list overrides everything else?**

It doesn't override the organization's settings. For Claude Managed Agents (beta header `managed-agents-2026-04-01`), the web search settings on the **Capabilities** page of the Claude Console apply to `web_search` in sessions too. When your organization restricts web search domains, a result reaches the agent only if the organization's restrictions and the agent's per-tool lists both permit it, so check whether the organization excludes that site. The same page can switch the feature off entirely. In that case, once an administrator disables web search, each `web_search` call hands the agent an error result, and the session carries on.